`client.beta.deploymentRuns` is the Anthropic TypeScript SDK resource for runs of beta Managed Agents deployments. It sits directly under `client.beta` as a top-level beta resource and has two methods. The `retrieve` method takes `deploymentRunID` and calls `GET /v1/deployment_runs/{deployment_run_id}`. The `list` method takes only request parameters and calls `GET /v1/deployment_runs`.

```
client.beta.deploymentRuns.retrieve(deploymentRunID, { ...params }) -> BetaManagedAgentsDeploymentRun
client.beta.deploymentRuns.list({ ...params }) -> BetaManagedAgentsDeploymentRunsPageCursor
```